**Design note: keeping tests and traces connected to Claude API traffic on `anthropic` Python SDK 1.x**

*Context.* Our test suite fakes HTTP responses, and our services export traces of outbound requests. Both mechanisms work by patching the `httpx` library. The `anthropic` Python SDK used `httpx` in 0.x, but 1.x sends its requests through `httpx2`, the maintained fork.

*Risk.* A tool that patches `httpx` stops seeing SDK traffic on 1.x, and it does so silently. For mocking, the names to look for are `respx`, `pytest_httpx` with its `httpx_mock`, `vcr` and `MockTransport`. For tracing and application performance monitoring (APM), they are OpenTelemetry's `HTTPXClientInstrumentor`, its module `opentelemetry.instrumentation.httpx`, and Sentry's `HttpxIntegration`.

*Approach.* Since no warning can be expected, we find the exposure by literal search before upgrading:

```bash
rg -n -F -e respx -e pytest_httpx -e httpx_mock -e vcr -e MockTransport \
  -e HTTPXClientInstrumentor -e opentelemetry.instrumentation.httpx \
  -e HttpxIntegration -e 'import httpx' -e 'from httpx'
```

Virtualenvs, `.git`, build output and vendored code are excluded from the search. The saved output is the checklist for the work, and we run the same command afterwards to verify it.

*Rules for the hits.* A module that imports `httpx` is read to see whether it hands `httpx` objects to the SDK. Those that only call other services, such as our weather and billing clients, are unrelated and stay unchanged. Tests that cover SDK calls are edited so that they still check something meaningful. Installed packages and vendored third-party code are never modified, even when they match.